Which prompt version should ship? A developer of a Claude-powered pharmacy-hours voice assistant keeps a sticky note naming the "current winner," and she changes it whenever a new attempt looks better on the conversations she has been reading.

Claude's eval hill-climbing loop (`/claude-api hillclimb`) replaces the note with a rule. The loop runs a fixed eval, changes something in the codebase, and runs again. After each scored round it updates `_state.json` with the round number. The `best` field in that file changes only when the round's test score beats the current best. Test cases are the ones kept apart from the train cases that are read during analysis, so a round that gains on train while test stays flat or drops advances the round number and leaves `best` where it was.